**Why did the version number on my Claude Managed Agents agent go up? All I did was reword its instructions.**

That is expected. An agent object is immutable per version, meaning a given version is never edited in place. Any update that changes the agent, even a small rewording of the system prompt, produces a new version, and the earlier one keeps its original contents.

You can see it in the Ruby SDK by comparing the object before and after:

```ruby
updated_agent = client.beta.agents.update(
  agent.id,
  version: agent.version,
  system_: "You are a helpful coding agent. Always write tests."
)
puts "#{agent.version} -> #{updated_agent.version}"
```

This is also why a session can name a specific version, using `agent: {type: "agent", id: agent.id, version: agent.version}`.